**Adding helpers to a slow job**

Halfway through a data pipeline rewrite, Mei watches three Claude instances work under a coordinating session and wonders whether two more would get her home sooner. She is running an agent team in Claude Code, the experimental feature that stays disabled until `CLAUDE_CODE_EXPERIMENTAL_AGENT_TEAMS=1` is set in settings.json or the environment. The coordinating session is the lead, and the other instances are teammates.

The test for growing the team is whether the work benefits from teammates working simultaneously. If Mei has two more pieces that can proceed right now, independently of the rest, scaling up makes sense. If the remaining steps wait on one another, extra teammates add tokens and coordination without matching speed. Three focused teammates often outperform five scattered ones, so with mostly dependent steps left she keeps the team at three.